**Clients are waiting to reconnect. The dispatcher's new address settings just applied cleanly. May I let them in before scaling anything up? (Self-hosted Claude Managed Agents, Kubernetes, upgrading from 0.16.0.)**

Bring the dispatchers back first. Once the proxy or address settings have applied with the running release's chart and any `.spec.replicas` conflict is resolved, start the dispatcher of each environment:

```bash
kubectl -n cma scale deployment cma-dispatcher --replicas=1
```

Run the command once per environment and change only the namespace, which is the `cma` value after `-n`. The deployment name and replica count stay the same. After that, start your own workers and your clients again. The servers were left running during the change, so they need no restart step in this procedure.